**What is the Etherscan thing in the Claude marketplace? I keep seeing it but I'm new to crypto.**

Etherscan appears in the Claude marketplace as a connector, meaning an add-on that gives Claude tools for reaching an outside service. It lets you explore wallets, tokens, transactions, contracts, logs, blocks and gas across 60+ EVM chains, a group of blockchain networks that includes Ethereum. Etherscan itself is a block explorer, a service for looking up public blockchain records, and its marketplace listing describes it as "the most-used block explorer in crypto." That ranking is the listing's own claim. Once the connector is added, you can ask Claude about onchain activity and it retrieves the data from Etherscan.